**What hierarchy should I expect if I wrap an Anthropic SDK call in my own OpenTelemetry span?**

Three levels: your span contains the SDK span, which contains the Claude API span. That requires SDK tracing set up in your application, a telemetry destination to receive the API spans, and the call made inside your span. This Python example uses an existing `client` and Managed Agents `session`, with the method under `beta`:

```python
from opentelemetry import trace

tracer = trace.get_tracer("my-service")

with tracer.start_as_current_span("summarize_issues"):
    client.beta.sessions.events.send(
        session.id,
        events=[
            {
                "type": "user.message",
                "content": [{"type": "text", "text": "Summarize the open issues"}],
            },
        ],
    )
```

Send all three kinds of span to the same observability platform so that it can show them as one trace.